Before approving a new tool for his platform team, Kwame, an engineering manager at a logistics firm, asks what is actually inside it. His developers write functions on AWS, release them, and increasingly build long multi-step jobs, so he wants to know whether all three areas are covered.

The AWS Serverless plugin in the Claude plugin marketplace contains three specialized skills. The core AWS Lambda skill covers full-lifecycle serverless development. The AWS Serverless Deployment skill deals with generating infrastructure as code, validating templates, testing locally and deploying to production. The AWS Lambda Durable Functions skill is for resilient, long-running multi-step applications. Kwame's three areas line up with these three skills, and his developers do not have to select one by hand, since the skills in AWS Serverless activate automatically based on context.